Someone choosing a Sonnet model to use with Zero Data Retention (ZDR) may ask whether the versions that have cyber fallbacks, which re-run flagged cybersecurity requests on another Sonnet model, are eligible. They are. ZDR compatibility holds for Claude Sonnet 5.5, the first Sonnet model to include such fallbacks, and it holds equally for Claude Sonnet 5.6.